A graduate student on the free Claude.ai plan is checking a statistics argument and wants to see each step that leads to the conclusion so he can catch mistakes. What suits him is manual chain of thought prompting, where the prompt asks for step-by-step reasoning before the answer.

Anthropic's "Best practices for prompt engineering for 2026" (November 10, 2025) lists four situations for it. The first is when extended thinking, Claude's feature that automates structured reasoning, isn't available, and the free Claude.ai plan is the article's example. The others are needing transparent reasoning that you can review, facing a task that requires multiple analytical steps, and wanting to ensure the AI considers specific factors. The student meets at least three of these. The simplest way to apply it is to add "Think step-by-step" to his instructions.